Someone sorting an organization's Claude billing paperwork can match each document to the event behind it. On a Team plan bought directly on the web, the start of a new billing cycle brings a subscription invoice, and a mid-cycle seat addition or upgrade brings a seat change invoice. Buying usage credits, where they are enabled, results in a usage credit receipt. A partial refund of an already issued invoice results in a credit note. These four are the document types that such an organization may receive.